`zoom-meeting-sdk-web` is a skill in the partner-built Zoom plugin, a Claude plugin for planning, building and debugging Zoom integrations. Its file is `partner-built/zoom-plugin/skills/meeting-sdk/web/SKILL.md` in the GitHub repository anthropics/knowledge-work-plugins. The skill's subject is the Zoom Meeting SDK for Web, which embeds Zoom meeting capabilities into web applications. It also covers setup of SharedArrayBuffer, which HD video, gallery view and virtual backgrounds depend on.